An IP clause review against a team's own positions cannot start until those positions are recorded. In the ip-legal plugin of anthropics/claude-for-legal they live in a practice profile, the plugin's CLAUDE.md file, which a cold-start interview writes. An absent profile, or one with unfilled placeholders, means Claude should halt and send the user to `/ip-legal:cold-start-interview`. Reading the profile comes ahead of reading the contract, an order set by the ip-clause-review skill.